**Claude for Teams / Enterprise and Claude Console as Claude Code providers**

Claude for Teams / Enterprise is the default recommendation among the API providers (the services through which Claude Code connects to Claude) for an organization. It puts Claude Code and claude.ai under a single subscription and leaves no infrastructure for the organization to run. Claude Console is the alternative that suits an organization working API-first or one that prefers pay-as-you-go billing.